**Resending a message-thread token after it has worked**

If a job redeems the credit token from a refusal in a message thread and later submits that token a second time, the Claude API turns the request down. Under fallback credit (beta header `fallback-credit-2026-07-01`), a token from a message thread is usable a single time. The repeat attempt returns a 400 `invalid_request_error`:

```text
fallback_credit_token: has already been redeemed; retry without it
```

Strip the token from the request and retry.